When a deck is mostly finished and feedback calls for changes to only a few slides, regenerating the whole presentation is unnecessary. Targeted edits to the specific slides in question, and repeated revision that preserves formatting and keeps slides compliant with the template, are capabilities of Claude for PowerPoint. That is the Claude add-in for PowerPoint offered to Pro, Max, Team, and Enterprise plans.